**I added a scope named `anthropic.access` to my Okta authorization server for Claude API federation. That finishes the permissions part, right?**

Only half of it. For Workload Identity Federation with Okta, the custom authorization server needs two related things. One is at least one scope that the service app can request, and `anthropic.access` works as an example name. The other is an access policy containing at least one rule that allows your service app to request that scope.

After creating the policy, make sure the workload names the scope in its token request, for example with the form fields `grant_type=client_credentials` and `scope=anthropic.access`. Okta rejects any `client_credentials` request that does not include a granted scope.